Confirming that new hookify rules ended up in the right place is done by listing the files after they are written. Ahead of that check, the user is shown a summary that names each created file and states its trigger, for example a `dangerous-rm` rule that fires on Bash commands matching "rm -rf". Both actions are instructions to Claude in the last step of the hookify plugin's `/hookify` command.